# How to handle Code Review requests as an Owner

Some problems with Code Review, the Claude Code feature that reviews pull requests, are sent to an Owner to fix. Ask the developer what they saw, then match it to a request below.

**Add a repository.** If `@claude review` starts nothing because Code Review isn't on for the repository, add the repository. A Claude Ship admin can do this as well. In a repository where a Claude Approvals policy reads Claude's review, a fresh comment holding only `@claude review` can still start a review.

**Raise the Code Review cap.** A skip comment from Claude containing "has reached its monthly code review spending cap" refers to the monthly spend limit for Code Review. Left alone, reviews come back when the next billing period starts. Raising the limit brings them back sooner.

**Add credits or raise the overall limit.** The phrase "has no extra usage available to pay for this review" points to one of two things: an empty usage credits balance, or an organization that has reached its overall monthly spend limit. Add usage credits, or raise that limit.

**Top up a small remainder.** The phrase "is too low to start another review" means the budget or balance still available is below the expected cost of one review. Raise the limit or add usage credits.

**Close the loop.** Once the budget is restored, tell the developer to comment `@claude review` on the affected pull request to get the review that was skipped. The conditions for comment commands still apply, so whoever posts the comment must have write access.